A code channel, in the Claude Tag API (beta, Claude Enterprise organizations only), is a Slack channel that was started from another channel. The originating channel is called its parent. Settings are normally inherited through three levels: the channel, its workspace and the organization's Slack defaults. For a code channel, the parent becomes an extra level between the code channel and the workspace, but only while the parent is a public channel in the same workspace. The parent passes down just two settings, `instructions` and `environment_id`.